**Once a quarter I review our Claude API keys and workspace memberships by hand at platform.claude.com. Can code do this?**

Yes, with the Admin API. It exposes to code the organization management you would otherwise do in the Claude Console, and auditing API keys and managing workspace access are two of its common uses. Automating onboarding and offboarding is another.

The resources it covers are organization members and their roles, invites, workspaces and their members, and API keys. With an `org:admin` access token, it also manages service accounts, federation issuers and federation rules.

Both Claude Console and Claude Enterprise organizations can use it. Be aware that most of the Admin API overview guidance applies only to Console organizations, so an Enterprise team should check availability before relying on it.